**Q: My teammate says New Look is automatically on for everyone running Claude Code in VS Code. I've had the extension for ages. Does that default cover me?**

Your teammate has overstated it. Anthropic's December 7, 2026 changelog ties the default to your first install: New Look, the redesigned chat panel and sessions list, is on by default if the first version of the Claude Code extension you installed was 2.1.339 or later, in desktop VS Code. Someone who first installed an earlier version falls outside that condition.

You can still use the redesign on version 2.1.333 or later. Check New Look (`claudeCode.newLook`) on the User tab of VS Code settings, then reload the window.